**Pull request description: fetch a GitHub OIDC token so CI can call the Claude API**

*Summary.* This change prepares our GitHub Actions workflow for Workload Identity Federation (WIF). The new step obtains a signed identity token, a JSON Web Token (JWT), from GitHub's hosted issuer at `https://token.actions.githubusercontent.com`. That JWT is not what authenticates our Claude API calls. It gets exchanged for a short-lived Anthropic access token, and the CI job calls the Claude API with the access token.

*The step.*

```yaml
- name: Fetch GitHub OIDC token
  uses: actions/github-script@v8
  with:
    script: |
      const fs = require('fs');
      const token = await core.getIDToken('https://api.anthropic.com');
      fs.writeFileSync('/tmp/gha-jwt', token);
```

The script passes the audience to `core.getIDToken`, awaits the token and saves it to disk.

*Alternative considered.* A shell step could run curl against `$ACTIONS_ID_TOKEN_REQUEST_URL` instead. It offers the same capability, using the same `https://api.anthropic.com` audience and the same `/tmp/gha-jwt` output path. I chose `actions/github-script@v8` because the team prefers JavaScript.

*Needed before this is useful.* Reviewers, please help confirm these prerequisites:

1. Someone on the team can edit workflow files in this repository and grant `id-token: write`, since the job gets no identity token without that permission.
2. Someone has permission in the Claude Console to create service accounts, federation issuers and federation rules for our Anthropic organization.
3. We have our Anthropic organization ID, which is listed on the Organization page at `platform.claude.com/settings/organization`.